Rafael manages a landscaping crew and subscribed to Claude Max on his Android phone to write quotes between jobs. Winter is slow, so he wants the charges to stop, but he can't remember which menu holds the option.

A Pro, Max, or Ultra plan bought through Claude for Android is handled directly on the Android device, and the cancellation finishes in Google Play. In Claude for Android, Rafael opens the side menu and taps the gear at the bottom, which may instead be his initials or photo. Next he taps "Billing," then "Manage subscriptions," and follows the prompts in Google Play to cancel. To skip the next charge, he has to complete this at least 24 hours before his next billing date. Max remains his to use until the current billing period ends.